**A late SDK does not delay the MCP specification**

If one SDK runs late with its beta or stable version, the Model Context Protocol (MCP) specification is still published on schedule. The late SDK is not moved to a different tier automatically either, because the existing tiering policy continues to govern that decision. What does happen is that Core Maintainers and the SDK Working Group receive an escalation, and the release guidance discloses the delay. This treatment of missed SDK milestones is part of SEP-3398, the release-cycle process proposal accepted 2026-10-14.